**Following an agent task sent to a cloud session (Python Agent SDK)**

Claude Code can dispatch a new agent's task to a cloud session. The `Agent` tool result then supplies a link to that session in `sessionUrl` and the task's ID in `taskId`. The agent's output is written to the file path given in `outputFile`, and the result also restates the task through `description` and `prompt`. Of the three status values a Python Agent SDK program can see on this tool's output, the one that marks a cloud dispatch is `"remote_launched"`.